Sponsorship contracts pile up at a regional football league before each season. Everything the reviewing agent needs is in the uploaded files, so the developer wants the standard tools without web lookups.

In Claude Managed Agents (beta), a contract-review agent with dynamic workflows (agent-written programs that run many agents in phases) can take the `agent_toolset_20260401` toolset with the `auto` permission policy and both web tools switched off. In Python:

```python
agent = client.beta.agents.create(
    name="Contract Reviewer",
    model="claude-opus-5-6",
    system=...,  # says when to start a workflow run
    tools=[{"type": "agent_toolset_20260401",
            "default_config": {"permission_policy": {"type": "auto"}},
            "configs": [{"name": "web_fetch", "enabled": False},
                        {"name": "web_search", "enabled": False}]}],
    multiagent={"type": "multiagent_20261001", "workflows": {"type": "enabled"}},
)
```

The policy goes in `default_config`, while `configs` names each tool to disable. Set a session budget, because every agent in a run uses tokens. Amazon Bedrock doesn't accept this `multiagent` type.